**Q: I keep second-guessing my layer order. In a Zoom immersive layout with a background, some speakers and an app overlay, which stacking numbers do the examples use?**

The immersive-mode examples in the Zoom plugin, part of Anthropic's knowledge-work-plugins repository, use three levels of `zIndex`, the Zoom Apps SDK stacking value where higher numbers appear on top. The background image, added with `drawImage`, sits at `zIndex: 0`, behind participants. Participant video feeds placed with `drawParticipant` use `zIndex: 1`. The webview overlay from `drawWebView` gets `zIndex: 2`, on top of everything. In those examples, the background is drawn on a 1280x720 canvas and placed at `x: 0, y: 0`.